A graduate student halted a long round of automated tuning on his federated learning job on Friday, and his advisor expects a write-up on Monday. He needs something others can reproduce, a machine-readable summary, and an up-to-date chart of progress.

If that tuning was an Auto-FL campaign in NVFLARE (NVIDIA FLARE), the `nvflare-autofl-report` skill is built for it. It comes with the NVIDIA FLARE plugin in the Claude marketplace and applies to an Auto-FL campaign that has been stopped or interrupted, which describes his case.

The skill generates four things:

- a reproducible final report
- a literature-outcome synthesis
- a JSON summary
- a refreshed progress plot

With the plugin added to Claude, he asks for the final report on his stopped campaign. The optimization itself belongs to a separate skill in the same plugin, `nvflare-autofl`.